**Q: I'm fairly new to the Claude API. I got the GET call for our organization's Compliance Settings figured out, and I'm assuming that changing them needs a different URL, probably one with "update" on the end. Is that how it works?**

No, the URL stays the same and only the method changes. The Claude API updates an organization's Compliance Settings through a POST request to `/v1/organizations/compliance_settings`, an operation named Update Compliance Settings. That is exactly the path you already call with GET to retrieve them.

```
GET  /v1/organizations/compliance_settings
POST /v1/organizations/compliance_settings
```

The first line is Get Compliance Settings, which reads the settings. The second line is Update Compliance Settings, which changes them.